**Q: Several of our vendor contracts require cancellation notice by certified mail. How does the claude-for-legal renewal tracker deal with the time the letter spends in the post?**

The renewal-tracker skill in the commercial-legal plugin of Anthropic's claude-for-legal repository computes a separate date on which the notice must be sent:

```
send_by_effective = cancel_by_effective - transit_buffer_days
```

Here `cancel_by_effective` is the last business day on which notice is effective, and `transit_buffer_days` is the allowance for delivery. The skill's rule on notice transit time says to fire the urgency alerts off `send_by_effective`. Its reasoning is that a 60-day window with a certified-mail requirement is really about 55 days, so a tracker that alerts on the received-by date is one that misses the deadline.